nCino Mortgage LO MCP, the Claude marketplace plugin for managing an nCino mortgage pipeline from Claude, lists four tools for loans and four for loan applications. The loan tools are `ncino_mortgage_create_loan`, `ncino_mortgage_get_loan`, `ncino_mortgage_list_loans` and `ncino_mortgage_update_loan`. Loan applications are covered by `ncino_mortgage_create_loan_application`, `ncino_mortgage_get_loan_application`, `ncino_mortgage_list_loan_applications` and `ncino_mortgage_update_loan_application`. Both groups use the same four verbs in their names: create, get, list and update.